**A conversation about an MCP server that saw trace context when the dashboard showed nothing**

Mei and Daniel run an agent that calls their Model Context Protocol (MCP) server through the Messages API's MCP connector.

**Mei:** Our observability platform has no Claude API spans for this request. But the server log shows a `traceparent` in `params._meta` of the `tools/call` request. Doesn't that prove the API traced it?

**Daniel:** No. The API sends that W3C value in two cases: your request has a `traceparent` header, or a destination receives the request's spans. A destination is the OTLP endpoint we register for export. Your client sets the header, so the first case explains the log.

**Mei:** Then why are the API spans missing?

**Daniel:** There are three things to check. The workspace needs an enabled destination that covers it. If coverage just started, spans can take up to a minute. And the API emits no span when the header's sampled flag is off.

**Mei:** Coverage has been in place for weeks. The flag in the log is off, though.

**Daniel:** That's the cause. With the flag off, the API still passes the `traceparent` to the MCP server and keeps the flag unchanged. Our server can use it to tell whether to record its own spans.

**Mei:** And on a sampled request?

**Daniel:** The value in `tools/call` references the MCP client span, and we put our server's spans under it.

**Mei:** We're trying Managed Agents next month. Do we lose this?

**Daniel:** It also works for servers connected with the Managed Agents MCP connector.